Kwame maintains a pre-join check for a language-exchange site. This sprint he is moving to a newer release of the diagnostics library, and next quarter the team plans to change which browsers it supports. He asks whether the pass and fail cutoffs can stay as they are.

The probe-sdk skill in the Zoom plugin for Claude advises recalibrating them. For the Zoom Probe SDK, the readiness policy is the set of `allow`, `warn` and `block` thresholds for network, audio and video outcomes, and the skill names two triggers for recalibration: upgrading the Probe SDK, and changing the browser support baseline. Both of Kwame's plans match a trigger, so he schedules a threshold review with the upgrade and another with the browser change. The skill also advises keeping the policy versioned, with `policy_version=2026-02` as its example.